**How do I give a task to a Claude Managed Agents session?**

*So I've got a session ID and I'm excited to try it, but where do I type the prompt? What does the payload look like in Python?*

Your prompt travels as an event of type `user.message`. Claude Managed Agents (beta) uses events for communication between your application and the agent, and the Python SDK sends them with `client.beta.sessions.events.send`:

```python
client.beta.sessions.events.send(
    session.id,
    events=[
        {
            "type": "user.message",
            "content": [
                {
                    "type": "text",
                    "text": "Create a Python script that generates the first 20 Fibonacci numbers and saves them to fibonacci.txt",
                },
            ],
        },
    ],
)
```

Here `client` is an `Anthropic()` instance. Both `events` and `content` are lists, and the words go in the `text` field of a text block. Make this call after opening the stream with `client.beta.sessions.events.stream(session.id)`.